An engineering manager at an insurance firm has been asked to draft a plan for updating old software, and his first draft only lists programming languages to replace. He suspects it is too narrow. Anthropic's Code Modernization Playbook would agree, because it says teams that modernize successfully tend to focus on three interconnected changes, which it calls pillars.

The first pillar is architecture transformation, which concerns how systems are structured. The second is technology stack modernization, which concerns what technologies power those systems. The third is development practice evolution, which concerns how people work with them. His draft covers only the second. A plan that follows the playbook would add a part on system structure and a part on working methods, and would treat the three as connected.